A contracts paralegal at a furniture manufacturer is reading a supplier's confidentiality agreement and wonders whether its rules for giving documents back at the end are fair. One line demands a sworn affidavit.

The `triage-nda` skill, part of Anthropic's legal plugin in the `knowledge-work-plugins` repository, tells Claude to test the return-and-destruction clause of an NDA (non-disclosure agreement) on four points. The obligation should be triggered on termination or upon request. Its scope should be returning or destroying confidential information and all copies. It should include a retention exception for copies required by law, regulation, or internal compliance or backup policies. Any certification should be reasonable.

On that last point the skill draws a clear line: certifying destruction is reasonable, while a sworn affidavit is onerous. The supplier's affidavit requirement would therefore fail the check. The skill says qualified legal professionals should review its analysis before anyone relies on it.